A church media volunteer streams the Sunday service to several websites at once. She already talks to Claude while planning each week and wonders whether the streams themselves could be set up in that same conversation.

Restream covers this. It is a plugin listed in the Claude marketplace at claude.com/marketplace/plugins/restream, and its listing summarizes it as "Create and manage live streams on 30+ destinations." The listing says this work happens directly from Claude.

To use it, she opens the Restream page in the marketplace and selects "Add to Claude." The plugin's tools include `create_event` and `edit_event` for events, along with `list_event_destinations` and `edit_event_destination` for the places an event goes.